**Worked example: an authenticated bot join with a Zoom ZAK token**

Suppose a bot named "Meeting Bot" has to join a Zoom meeting as an authenticated user. It needs a ZAK token (Zoom Access Key), a short-lived credential generated through the Zoom REST API that proves a bot or app is authenticated as a specific Zoom user. The time to live (TTL) is configurable and is typically 1-2 hours. The steps below follow the bot authentication reference in the Zoom plugin from Anthropic's knowledge-work-plugins repository.

First, the server trades an authorization code for an OAuth access token. The client ID and client secret go into a Base64-encoded Basic header:

```bash
curl -X POST "https://zoom.us/oauth/token" \
  -H "Authorization: Basic {BASE64(client_id:client_secret)}" \
  -d "grant_type=authorization_code&code={auth_code}&redirect_uri={redirect_uri}"
```

Next, the access token is used to request the ZAK. This call requires the OAuth scope `user:read:zak`.

```bash
curl -X GET "https://api.zoom.us/v2/users/me/token?type=zak&ttl=7200" \
  -H "Authorization: Bearer {access_token}"
```

The JSON response carries the ZAK in a field named `token`.

Last, the bot joins through the Zoom Web SDK and passes that value as `zak`:

```javascript
ZoomMtg.join({
  signature: signature,      // JWT signature (always required)
  sdkKey: clientId,
  meetingNumber: meetingNumber,
  passWord: password,
  userName: "Meeting Bot",
  zak: zakToken,             // ZAK token for authenticated join
  success: (success) => console.log('Joined'),
  error: (error) => console.error(error)
});
```

The ZAK is added to the call and does not take the place of the JWT `signature`, which authenticates the application to the Meeting SDK and is always required. The `sdkKey`, `meetingNumber`, `passWord` and `userName` parameters are passed alongside both tokens.